Evaluation against test/sandbox systems is the stated purpose of Anthropic's experimental Claude for Healthcare plugin, which is offered as-is. Anthropic warns that it lacks validation for clinical use, is not a medical device, and should not drive coverage or patient-care decisions unless a qualified human reviews them. A payer team that wants to evaluate it first adds the marketplace and then installs the plugin:

```
/plugin marketplace add anthropics/healthcare
/plugin install healthcare@healthcare
```

Among the skills this brings in is the Prior Authorization Review Skill.